A Go service for a logistics planner groups an agent's parallel threads in a sidebar. Some threads belong to a workflow run and others do not, and the developer has been guessing from creation times.

Claude Managed Agents (beta) answers this in the `session.thread_created` event, which signals that a multiagent thread was created. It includes `workflow_run_id`, holding the run's ID for a workflow run's thread and `null` for any other thread.

Both the field name and the empty value depend on the SDK language. The field is `WorkflowRunID` in Go and C#, `workflowRunId` in Java and `workflowRunID` in PHP. The empty value is `None` in Python, `nil` in Ruby, `Optional.empty()` in Java and `""` in Go. The Go service should therefore compare `WorkflowRunID` with the empty string to find threads outside any run.